**Q: I'm new to Claude Code plugins. Can I try Token Weather once without installing it for good?**

Yes, the `--plugin-dir` option loads the Token Weather mod for a single session. Clone the anthropics/claude-code-playground repository, move into the mods folder, check the plugin, and then start Claude Code with it:

```bash
git clone https://github.com/anthropics/claude-code-playground.git
cd claude-code-playground/claude-code/mods
claude plugin validate ./token-weather
claude --plugin-dir ./token-weather
```

Run the last two commands from `claude-code/mods`, the parent of the mod's folder. You need Claude Code 2.1.287 or later and a terminal. Once the session starts, work as normal, and the context-window forecast above the prompt updates after each turn.